**Design note: picking a limit for a user-facing Claude agent**

**Context.** An agent on the Claude API makes several model calls per task while a person waits. Most tasks finish quickly and a few run far too long. The design needs a limit on the longest ones.

**Options.** Limits count one of three things, and each unit offers a stop (enforced by the API or by your code) and a signal (a count the model sees and paces itself to):

- Tokens: `max_tokens` is the API's stop, and a task budget is the signal.
- Calls: a turn cap in your code is the stop, and a last-call message is the signal.
- Seconds: a timeout in your code is the stop, and a clock shown to the model is the signal.

**Selection rule.** Count seconds when a user is waiting, calls when looping is the danger, and tokens when replies run long.

**Considered: a task budget.** A task budget gives the whole agent loop one token allowance, shared by all of its requests, that covers thinking, tool calls, tool results and text. The model adjusts its work to the remaining amount. Enforcement is not deterministic, and an overly tight budget can lead the model to stop early or skip steps. A budget also constrains seconds only indirectly, which is a poor match for a requirement stated in seconds.

**Decision.** Because a person is waiting, the limit is in seconds. The agent shows the model a clock by adding the elapsed time against the limit to the end of the newest user message before each request, and a timeout in code covers cases where the clock isn't respected.